An MCP server's authorization server can turn down an administrator's request to trust an identity issuer, and the Claude Compliance API feed currently separates three kinds of refusal. A report that the issuer is already registered appears as "issuer_in_use". A refusal because the request is not permitted appears as "access_denied". Every other refusal appears as "authorization_server_rejected". All three accompany the outcome "refused", while an accepted issuer has the outcome "success" and the code "success". The codes, which may gain new values, are in `result_code` on the `mcp_server_managed_auth_issuer_registered` activity from GET `/v1/compliance/activities`.